**Turning off tips in the Claude Code spinner**

*Question:* While Claude works, Claude Code keeps showing me lines like "Use plan mode to prepare for a complex request before making changes." I've used it for ages and don't need them. Off switch?

*Answer:* Set `spinnerTipsEnabled` to `false` in any settings file; `/config` lists it as **Show tips**. The key is a Boolean, `true` by default, and it governs the short feature tips that rotate through the spinner line.

```json
{
  "spinnerTipsEnabled": false
}
```

Be aware that `false` hides every tip. Custom tips added through `spinnerTipsOverride`, the key for supplying your own, disappear along with the built-in ones.